**Replacing `AddJwtBearer` when tokens are opaque (C#)**

A Model Context Protocol (MCP) server written in C# needs something other than `AddJwtBearer` once its authorization server issues opaque tokens. The preferred substitute is the authorization server's own ASP.NET Core library, where one is available. Failing that, and provided the authorization server supports token introspection, install `Duende.AspNetCore.Authentication.OAuth2Introspection` and call `AddOAuth2Introspection`. Audience validation is then left to your code, and the place to verify `aud` is the handler's `OnTokenValidated` event.